**A tip about `/focus` flashed by while Claude Code was working. What is it?**

*I'm pretty new to this. The little spinner showed a hint mentioning `/focus`, and it vanished before I could read the rest. What was it suggesting?*

The hint was pointing you to a stripped-down view of the conversation. The `/focus` command in Claude Code gives you a view with just three things: your prompt, a one-line summary of the work, and the response. The hint itself is a spinner tip, a suggestion shown with the spinner, and Claude Code 2.1.269 added this one on September 11, 2026. To try the view, type the command:

```
/focus
```